**Claude Code popped up "Autocompact now defaults to 400k tokens" with two Apply choices. What's the difference? I've saved custom sizes for a couple of models and don't want surprises.**

This one-time prompt decides which of your native 1M models use `auto`, the default auto-compact window that compacts the conversation near 400K tokens on current 1M models such as Sonnet 5 and later or Opus 4.7 and later.

**Apply (all models)** moves all of them to `auto`, and you lose the sizes you saved for them.

**Apply** for the current model only moves that one model to `auto`. The others keep their saved size, or get 1M saved if they were on `auto`.

Since your saved sizes matter to you, avoid the all-models option. A third choice, **Keep**, leaves every saved size in place.